The warranty questions at an appliance maker scored the same with and without the warranty instructions, and the team lead is ready to remove them and call it tested. Anthropic's single-agent-loop-kit points out a gap. The instructions are a skill, written when a subagent was folded into the main agent, and taking a skill out changes the prompt that every task sees. The system she would then keep is the one without the skill, yet only its own domain's tasks have been run that way in the skill-removal check. Running the whole eval without the skill is a further paid run, and no earlier yes covers it. The kit's fold step therefore has the agent doing the work put that run to the person at the check-in, together with its estimate, so that the lead decides whether to pay for it.